**Decision guide: prompt-based hook or command hook?**

Claude Code plugins can respond to events through hooks, and a hook can be prompt-based or a command. The hook-development skill, part of Anthropic's plugin-dev toolkit, makes this choice the second of nine implementation steps. It comes after identifying which events to hook into (PreToolUse, Stop or SessionStart, for instance) and before writing the configuration in `hooks/hooks.json`.

*Start from prompt-based.* The skill says most use cases should be handled by prompt-based hooks, the flexible type, in which an LLM makes a context-aware decision:

```json
{
  "type": "prompt",
  "prompt": "Evaluate if this tool use is appropriate: $TOOL_INPUT",
  "timeout": 30
}
```

*Check the event.* The skill lists Stop, SubagentStop, UserPromptSubmit and PreToolUse as the events that prompt-based hooks support.

*Switch to a command hook for two reasons.* Command hooks run bash commands, and the skill reserves them for checks that are performance-critical or that need to be deterministic.

*Account for the extra work.* The fourth workflow step, creating hook scripts, applies only to command hooks. An author who takes that route has three working scripts in the skill's `examples/` directory to study. For validating a file write, the example is `validate-write.sh`. For validating a Bash command, it is `validate-bash.sh`. For loading context when the SessionStart event fires at the beginning of a session, it is `load-context.sh`.